Nothing is kept on the server after the response when a Claude Messages API request to `/v1/messages` includes a system instruction placed partway through `messages`. That instruction is part of how the request is shaped, and it is processed on the standard inference path. This data handling describes mid-conversation system messages, the `{"role": "system"}` entries that developers append instead of editing the top-level `system` field.